**If I edit a Claude Tag Bundle's instructions, sessions that are already running keep the old ones, right?**

Yes. With Update Bundle in the beta Claude Tag API, sessions that start after the change use the new instructions, and sessions already running keep the ones they started with. The endpoint changes a Bundle's name, description or instructions:

```
POST /v1/organizations/claude_tag/bundles/{bundle_id}
```

It is a partial update, so any field you leave out of the request stays unchanged. To clear `description` or `instructions`, send null or an empty string. This body, for example, clears the description and leaves the name and instructions alone:

```json
{"description": null}
```